**How an MCP server announces new or altered event types**

A plugin gets loaded, a data source gets connected, or a schema gains a field: in each case the event types that a Model Context Protocol (MCP) server offers no longer match what clients listed earlier. The Events extension, defined in SEP-3415 (Final, created 2026-10-05), covers both changes to the set of types and edits to one type's `description`, `delivery`, `inputSchema` or `payloadSchema`. Provided the server declared `listChanged: true` in its `io.modelcontextprotocol/events` capability settings, it reports such a runtime change by sending `notifications/events/list_changed`.